Announce it to the Working Group or Interest Group beforehand, batch it with others, keep it rare and write it into a changelog: that is how a breaking change should be handled for a Model Context Protocol (MCP) extension at the Beta stage. The preferred approach there is to add to the design, with a new optional field or a capability flag in the settings object. No such limits bind the earlier stage, where any part may be altered at any moment, and that stage is called Experimental.